A support engineer receives a log from a customer whose desktop app cannot get past sign-in. The app waits half a minute and gives up:

```
[AUTH] Calling SDKAuth...
[AUTH] Waiting for callback...
[Still waiting after 30 seconds...]
ERROR: Authentication timeout
```

This log matches the symptom in the Windows message loop guide of the Zoom plugin, a partner-built plugin in Anthropic's knowledge-work-plugins repository. The app uses the Zoom Windows SDK, calls `SDKAuth` to authenticate, and times out because the callback never executes. The guide traces the chain this way: messages queue up, they are never dispatched, the callback never fires, and the wait ends in a timeout.

The SDK delivers callbacks through Windows messages, so the engineer tells the customer to process those messages with `PeekMessage()` or `GetMessage()` while waiting for the authentication result.